Priya maintains a booking service and opens every conversation with Claude by explaining which repository to use and what its build conventions are. She wants each task to begin with that code already checked out.

Projects in Claude Code, a public beta on Pro, Max, Ultra, Team, and Enterprise plans, handles this. A project is one conversation in which Claude starts a thread for each task, and a cloud thread runs as a cloud session. Once Priya adds her repository to the project, every later cloud thread clones it and starts with its `CLAUDE.md` loaded, even when the task never touches that code.

She has three ways to add it: in the **New project** dialog, in **Project settings > Environment**, or by asking Claude in the project conversation to add it to the project.